**We track prices on six vendor sites that never change. A teammate wants `unrestricted` networking "to be safe." Is that right for Claude Managed Agents?**

Not for this job. Since you know the six sites, keep the environment on `limited` networking and list them in `allowed_hosts`. The agent's `web_search` and `web_fetch` tools can then reach them, and the sandbox can reach those same hosts.

`unrestricted` is the option for jobs whose sites can't be listed in advance. It gives the whole sandbox full egress, not only the web tools, so it widens access considerably. If a later job does need that mode, whoever owns the job should choose it knowing this, and secrets and sensitive files should stay out of that sandbox.